A manually provisioned MCP tunnel on Claude Platform (research preview) has no `setup` service in its Docker Compose file, so its token is replaced through the Claude Console. Every host then needs the new value in its `TUNNEL_TOKEN` environment variable, followed by a cloudflared restart:

```bash
docker compose up -d cloudflared
```

To begin the process, open the tunnel detail page and click **Rotate token**.